**I thought `/list-agents` in Claude Code only showed subagents. Why are my other terminals in there, and why is one missing?**

The command lists everything Claude can reach from the current session, and subagents are only one group. You will see subagents, which run inside the current session; teammates from this session's own agent team; and your other local Claude Code sessions on the same machine, background sessions included. A local session is listed only when it binds an inbox socket, so a session that hasn't bound one won't have a row. Cloud sessions and Remote Control sessions on other machines also show up, but only while the current session is connected to Remote Control.